**Scripts the validator couldn’t follow**

**Scripts the validator couldn’t follow** is the Claude plugin directory finding for a script, run by a hook or an MCP server, that contains any of five things: a package launcher (a command like `npx` that downloads a package and runs it), a package install, a shell variable other than `${CLAUDE_PLUGIN_ROOT}`, a command substitution, or a call to another file in the plugin. The plugin is held for a reviewer.